**Q: Terraform apply for the EFS bucket died with "One or more users named in the policy do not belong to a permitted customer." Cause?**

That error points to domain-restricted sharing in your Google Cloud organization. This setting permits IAM grants only to members of your own organization, and it's the default for organizations created on or after May 3, 2024.

The Terraform setup file for customer-owned storage in Enterprise Frontier Safeguards (EFS, in beta) grants access to Anthropic's service accounts. While domain-restricted sharing is on and the required accounts haven't been allowed, the apply stops with an error like yours. Allow the seven `anthropic-efs-*` accounts at `anthropic-storage-us.iam.gserviceaccount.com` and your project's Cloud Storage service agent in each constraint that applies to the project, and give the policy change up to 15 minutes to take effect.